**`federated_actor` on Claude Models on Google Cloud (Anthropic managed)**

`federated_actor` is how the Safety Cases API (beta, part of Anthropic's Compliance API) reports the sender of a flagged message on Claude Models on Google Cloud (Anthropic managed). It appears in the `actor` field of a message read and names the Google Cloud caller. `subject` holds the caller's identifier, and `provider.project_number` holds the number of the project.